**Q: We zip up internal Claude plugins in a build job and someone adds them by hand afterward. Can the job publish them itself?**

Yes, if you're a Claude Enterprise organization. The Plugins API supports publishing from your own pipeline, and the job picks one of two endpoints depending on whether the plugin already exists:

- First release of a plugin: `POST /v1/organizations/plugins` uploads it as a new plugin.
- Any later release: `POST /v1/organizations/plugins/{plugin_id}/versions` uploads a new version of the existing plugin identified by `{plugin_id}`.

Both are `POST` endpoints, so give the job an Enterprise Admin API key with the `write:plugins` scope. Store each plugin's ID where the job can read it, because the version upload needs it in the path.